**The SDK worker image in a sandbox-per-session deployment**

An SDK worker image is what each per-session container runs when self-hosted Claude Managed Agents sessions attach memory stores. It takes the place of `ant beta:worker run`, since the `ant` CLI worker doesn't mount stores. The entrypoint builds an `EnvironmentWorker` and calls `handle_item()` without arguments, as in this Python line:

```python
task = asyncio.create_task(EnvironmentWorker(client, workdir="/workspace").handle_item())
```

Session, work and environment IDs arrive through the forwarded `ANTHROPIC_*` variables. Claiming work is not the image's job: `ant beta:worker poll --on-work`, or the SDK poller, remains on the host.